Revenue forecasting and strategy adjustments each draw on a different part of a deal tracker. Forecasting is helped by a pipeline view that displays deal stage, size and likelihood. Strategy changes are informed by patterns that emerge when buyer or investor feedback is written down and kept. Both points are stated in the Important Notes of deal-tracker, a skill in the investment-banking plugin of Anthropic's anthropics/financial-services GitHub repository.